**Q: I work in the Desktop app's Code tab over SSH. A colleague's Claude Code workflows pause at the usage limit, while my agents fail. What's different?**

SSH alone rules it out. In the Code tab (v2.1.319 or later), pausing a dynamic workflow run at the claude.ai usage limit applies to a local session you started yourself, signed in with a subscription without usage-based billing. The run doesn't pause, and the affected agent fails, in these cases:

- an SSH, WSL, or scheduled task session
- a session started from Remote Control or through a corporate launcher
- any time `CLAUDE_CODE_DISABLE_NONESSENTIAL_TRAFFIC` is set

After the limit resets, ask Claude to relaunch the workflow.